A serious adverse event (SAE) is defined in Anthropic's clinical-trial-protocol skill per 21 CFR 312.32 for drugs or 21 CFR 812.3(s) for devices. An event is serious if it meets any one of six criteria: death, life-threatening, hospitalization (new or prolonged), persistent or significant disability, congenital anomaly or birth defect, or an important medical event requiring intervention. The skill excludes planned protocol hospitalizations, elective procedures and social admissions from the definition it places in subsection 8.3.2.